**Sticky routing as a spend control**

Sticky routing lowers the cost of multi-turn use of server-side fallback, the Claude API beta that retries refused requests on another model. It skips the first model on later turns, provided those requests still carry the `fallbacks` field. The attempt it skips was likely to be declined, and a skipped attempt is not billed. One side effect to plan for is that a turn served by sticky routing gets no fallback credit.